The Logs page (platform.claude.com/logs) and the Usage page (platform.claude.com/usage) are the two places in the Claude Console that Anthropic recommends for monitoring Claude API keys. Both should be reviewed regularly. Close monitoring of usage and logs is one of the best practices for API key security, which aim to prevent unauthorized access and charges to a Claude Console account.